**Need a working curl command for an enrollment link**

Just want something to paste into a terminal that creates an enrollment link for a user profile on the Claude API.

**Answer:** Set `USER_PROFILE_ID` to the profile's `uprof_...` ID and `ANTHROPIC_API_KEY` to your key, then call the Create Action URL endpoint:

```bash
curl https://api.anthropic.com/v1/user_profiles/$USER_PROFILE_ID/action_urls \
    -H 'Content-Type: application/json' \
    -H 'anthropic-version: 2026-10-21' \
    -H "Authorization: Bearer $ANTHROPIC_API_KEY" \
    -d '{
          "action": {
            "type": "enroll_end_user"
          }
        }'
```

The `enroll_end_user` action has the end-user that the profile represents enroll in a program. The response includes the `url` that sends that end customer to the Verification Portal, and `expires_at`, the time when the link stops working.